**The Claude for Government Web import in a newly added organization**

The Claude for Government Web import, which copies a user's conversations and projects into Claude Desktop, isn't always enabled in an organization that an administrator adds. The administrator should test it with one person: move that person into the new organization first and have them start an import. If Claude Desktop doesn't offer the import, the administrator asks their Anthropic representative to enable it before moving in everyone else.